After many revisions, the landscape scene that Ingrid must hand to a colleague is full of default labels and names that no longer describe anything. She started fixing them one by one and gave up partway through the materials.

Claude Desktop with the Blender connector can do this cleanup, because it reads the open scene through Blender's Python API. Claude can rename the data blocks, such as objects, collections and materials, so that each name matches its contents, and it can point out misleading ones. A prompt that works:

```
Look at the open scene and rename the data blocks so each name matches what it contains. Flag any names that are misleading, like a collection called "rocks" that only contains pebble meshes.
```

Blender must be running on the same machine, and the new names reach the file when Ingrid saves.